When picking a model for an agent, you can choose among Claude Opus 4.6, 4.7, 4.8, 5, 5.5 and 5.6 plus `claude-opus-4-5-20251101`, or Claude Sonnet 4.6, 5, 5.5 and 5.6. Claude Haiku 5.5 and `claude-haiku-4-5-20251001` work too, as do Claude Fable 5, 5.1 and 5.2, and Claude Mythos 5, 5.1 and 5.2 along with `claude-mythos-preview`. IDs follow a pattern such as `claude-opus-5-6` or `claude-fable-5-2`. Together these make up the supported models of Claude Managed Agents, a beta feature on the Claude API and Claude Platform on AWS.